A data engineer named Tunde is walking three new teammates through setup. Two carry Android phones and one has an iPhone, and he has been pasting different store links into chat so that each person can install the Claude app.

Claude Code has a command for this. Inside any Claude Code session he can run:

```text
/mobile
```

It shows a QR code for claude.ai/mobile, an address that opens the right app store for whichever phone scans it. One code therefore serves all three teammates, and each lands on the store where the Claude app can be installed.

The commands `/ios` and `/android` do the same thing as `/mobile`, so a teammate who remembers only one of those names still gets the QR code for claude.ai/mobile.